A team that wants several Claude Managed Agents sessions to share the same model, system prompt, tools, MCP servers and skills puts those settings into one versioned object that can be used again. That object is called an agent configuration. For developers who prefer to create an agent, adjust its settings and try it out visually, the Claude Console offers an interface for those three tasks, named the Console agent builder.